Dana, a polite bookkeeper, wanted Claude to start over in a thread about invoices. She wrote this, and Claude handled it as a regular request instead of resetting:

```text
@Claude !restart please, the numbers look off
```

The extra words caused it. In Claude Tag, a command is an exact `!` word placed right after `@Claude`, and six commands must stand alone: `!help`, `!configure`, `!restart`, `!status`, `!mute`, and `!unmute`. Adding any words to one of these turns the message into an ordinary prompt, so the fixed action never runs.

The fix is to send the command with nothing attached:

```text
@Claude !restart
```

Once Claude confirms that the replacement session is ready, Dana can explain the problem with the numbers in a separate message.